**`truncated` on a `text` block**

On a `text` block in a Compliance API remote session transcript, `truncated` is true when the text exceeded the server-defined maximum of approximately 1 MiB and was shortened, or when it is Claude Code's placeholder for content too large to store. On sessions returned as the messages of the user's chat, it is also true when part of the message is left out, for example its files, the words before an edit, or wording an app added for the assistant. A false value does not show that the text is all the assistant received.